**Q: I picked Public client for my in-browser app because that's where the Claude Console lists browsers. A teammate says Sign in with Claude won't work that way. Who's right?**

Your teammate is. The Console does list browsers under **Public client**, but the token endpoint for signing in with Claude doesn't support CORS, the mechanism that lets browser code call a different origin. For an app that runs only in a browser, add a back end (a server that you run) and choose a confidential client. That back end then authenticates your app with either a client secret or a signed JWT called a client assertion. Public clients suit desktop, mobile, and CLI apps without a back end. The feature is a Beta Service, so endpoints and behavior can change.